**Q:** I was traveling and missed the shutdown date for the Claude Science desktop app. I assume it's too late to move my projects over?

**A:** For most people it isn't too late. You can add work from the standalone Claude Science app to Claude at any time, including after your app access has ended, by going to claude.ai/move-claude-science. You can also come back and add more later.

There is one cutoff: organizations with HIPAA compliance enabled can't add work after March 31, 2027. Plan settings can also get in the way. On Team and Enterprise, your admin may need to allow adding app work first, or adding may not be available for your organization yet. In the meantime, keep the computer and data folder that hold your work.